`TaskUpdate` calls are handled in two ways by a Python Agent SDK todo tracker. When the input's `status` is `"deleted"`, the tracker drops the task from its `tasks` dict and redraws the summary. For any other update, it overwrites `status` and the active label `activeForm` on a known task when they are present. An ID that the tracker never recorded is ignored.

```python
if block.input.get("status") == "deleted":
    self.tasks.pop(task_id, None)
    self.display_progress()
    return
task = self.tasks.get(task_id)
if not task:
    return
if block.input.get("status"):
    task["status"] = block.input["status"]
active = block.input.get("activeForm") or block.input.get("active_form")
if active:
    task["activeForm"] = active
self.display_progress()
```